**I'm new to Anthropic's admin side. What kind of key do I need to read our Claude Code managed settings configuration? Will any API key work?**

Not just any key. The Get Claude Code Managed Settings Configuration endpoint, `GET /v1/organizations/claude_code/managed_settings/configuration`, accepts an organization-level Admin API key, and that key has to carry the `read:claude_code_managed_settings` scope. So check two things about the key you plan to use: that it is an Admin API key at the organization level, and that it has this scope. Keep in mind that the endpoint is part of the Claude Code Managed Settings API, a beta offered to Claude Enterprise organizations only, and that every call also needs the header `anthropic-beta: ce-claude-code-managed-settings-2026-10-06`.